# Briefing for Non-Lawyer Staff: Where `/ip-legal:takedown` Stops

The `/ip-legal:takedown` skill, in the ip-legal plugin of Anthropic's anthropics/claude-for-legal repository, handles DMCA takedown notices with `--send`, triage of received notices with `--respond` and counter-notices with `--counter`. Its instructions to Claude include several planned stops and one labeling rule.

The earliest stop concerns setup. Claude loads the practice profile at `~/.claude/plugins/config/claude-for-legal/ip-legal/CLAUDE.md` before anything else. A missing file or leftover `[PLACEHOLDER]` markers ends the run with a direction to use `/ip-legal:cold-start-interview`, since the skill relies on the approval matrix and practice profile.

Fair use produces the next stop, in `--send` mode. The fair-use gate (*Lenz*) is its own checkpoint and comes ahead of the one the skill calls the loud gate. When fair use is judged "debatable" or "likely," drafting ends and the matter goes to attorney review. The loud gate itself runs in both `--send` and `--counter` before final output is written.

A pause also sits between triage and countering. When `--respond` recommends a counter-notice, the work passes to `/ip-legal:takedown --counter` only once the triage memo has been reviewed and the choice to counter has been made deliberately.

Users who are not lawyers receive a one-page brief for an attorney conversation before the gate clears. The skill singles out counter-notices here, because they are the step before litigation.

The labeling rule concerns the header `PRIVILEGED & CONFIDENTIAL — ATTORNEY WORK PRODUCT`. Internal drafts, pre-send briefs, fair-use analyses and triage memos keep it, per the `## Outputs` section of the plugin config. A notice or counter-notice going to the service provider's designated agent must omit it, because the skill regards that document as an unprivileged statement made in a statutory process.